**`WebFetch` output in the Python Agent SDK**

The `WebFetch` tool, which fetches a URL and runs a prompt on its content, returns a dict with six keys in the Claude Agent SDK for Python:

```python
{
    "bytes": int,  # Size of the fetched content in bytes
    "code": int,  # HTTP response code
    "codeText": str,  # HTTP response code text
    "result": str,  # Answer to the prompt, or page text
    "durationMs": int,  # Time to fetch and process the content, in milliseconds
    "url": str,  # URL that was fetched
}
```

Note that `result` can hold either of two things: an answer to the prompt or the text of the page. The `durationMs` figure covers both fetching and processing.